**Q: So I just got a 409 back with `skill_read_blocked_undecryptable` in it, and my first thought was that I'd mistyped the skill's ID. Is that what this Claude platform error is telling me?**

No, the error is about encryption. In the Claude platform's Skills API, `skill_read_blocked_undecryptable` comes with HTTP status 409 and is defined this way: "A custom skill the request names is stored under an encryption key state the workspace cannot currently decrypt."

The code therefore refers to a custom skill named in your request. The problem it reports is that the workspace cannot, at present, decrypt the encryption key state under which that skill is stored.